**Reading an organization's Compliance Settings through the Claude API**

To see the Compliance Settings that an organization has, a developer makes a retrieval call among the Claude API's beta organization endpoints. The path begins with `/v1/organizations`, ends with `compliance_settings`, and is requested with the GET method. Anthropic's API reference calls this operation Get Compliance Settings and describes it as "Retrieve your organization's Compliance Settings."

```
GET /v1/organizations/compliance_settings
```